An investment thesis built from IBES consensus estimates, historical fundamentals, price performance and macro context is one of the outputs offered by the LSEG plugin for Claude. The four inputs are brought together in what the marketplace listing calls a research snapshot. The workflow that generates it is Equity Research, grouped with Option Volatility under the heading Equities & Derivatives.